**The discovery document for signing in with Claude shows two ID token algorithms and two subject types. So my app has to handle every combination, right?**

No, your app sees less variety than those lists suggest. In signing in with Claude (beta), `id_token_signing_alg_values_supported` contains `ES256` and `RS256`, but an individual app uses one of them. ID tokens use ES256 unless you switch the app to RS256 in the Claude Console, and you should accept only the algorithm your app is set to, except during a switch.

Subject types work similarly. Although `subject_types_supported` contains both `public` and `pairwise`, the `sub` claim that your app receives in the ID token is always the pairwise kind.